Two engineers at a theater-prop rental company each wrote code to hash Anthropic access records, and the outputs disagree. They need fixed answers to settle which is right.

Claude Platform's Access Transparency transparency log (beta, Compliance API) has three test vectors built on the example `anthropic_access` event `activity_01GPXmAhizavrUuoXNn3tzeA`. Each is a base64 leaf hash: SHA-256 of `0x00`, the version byte, and the canonical JSON.

```python
import base64, hashlib

def h(version, body):
    return base64.b64encode(hashlib.sha256(b"\x00" + version + body).digest()).decode()

body = b'{"accessed_at":"2025-07-08T18:39:58Z","accessor_department":"Trust & Safety","actor":{"email_address":null,"type":"anthropic_actor"},"created_at":"2025-07-08T18:40:00Z","id":"activity_01GPXmAhizavrUuoXNn3tzeA","organization_id":"org_015gtSHLz269eTwgrH8NX5yk","organization_uuid":"25f6429a-3293-49bf-afed-cb312911554b","reason_code":"safety_review","resource_details":{"id":"msg_01HXAMPLE12345678","parent":null,"type":"message"},"type":"anthropic_access","workspace_id":"wrkspc_01PaGUP2rbg1XDh7Z9W1CEpd"}'
with_profile = body.replace(
    b'"workspace_id"',
    b'"user_profile_id":"uprof_01H7Z9W1CEpdPaGUP2rbg1XD","workspace_id"')

assert h(b"\x01", body) == "6ro7vTcFq+sYDZiiGvZaFetUIoMSLig3DGDrCKK1HFU="
assert h(b"\x02", body) == "1iKC1LbEakcNTfp8OwW4LtItQu4+/K/pzaDDLVIA5XE="
assert h(b"\x02", with_profile) == "onAlpkDfdXmHPvbffiTpHAgBacf/mJCzTfNDibDrYp4="
```

The first two share identical JSON and differ only in the entry's first byte. The third adds the optional `user_profile_id`, and for that event the `0x02` entry is the only one to rebuild.